Ravi's reporting agent looks up sales figures without interruption, yet it stops to ask for approval when it tries to save its summary to disk. He listed both abilities for the agent and expected both to run unattended.

The Claude Cookbook's guide to migrating from the OpenAI Agents SDK (March 9, 2026) explains the difference for the Claude Agent SDK in Python. `allowed_tools` is an allow-rule that makes a tool available to the agent. Whether the agent can call the tool without user approval depends on a second setting, `permission_mode`. Read-only custom tools run freely by default. Tools that write files or run shell commands prompt unless `permission_mode` is `"acceptEdits"` or `"bypassPermissions"`.

Ravi sets the mode in the agent's configuration:

```python
from claude_agent_sdk import ClaudeAgentOptions

options = ClaudeAgentOptions(
    model="claude-sonnet-5-5",
    allowed_tools=["Read", "Edit"],
    permission_mode="acceptEdits",
)
```